Lanes on the timeline minimap represent threads: in a multiagent Claude Managed Agents (beta) session, the Claude Console session viewer draws one lane per thread on this zoomable overview, and selecting a lane displays that thread. The Threads tab of the Inspector side panel complements it with each thread's status, context size, and cost. Selecting a thread there reveals details such as agent, model, context usage, and cost. The viewer is limited to Developers and Admins.